**Reading the `event read limit` log line**

At startup, a self-hosted Claude Managed Agents server logs an `event read limit` line. Its value is the largest amount of a single thread's events that the server will read into memory, and a session is permanently ended once a turn reads a thread above it. Unless an operator overrides it, the value follows from the container's memory limit. The setting behind it is `limits.max_event_read_bytes` (variable `CMA_LIMITS__MAX_EVENT_READ_BYTES`, default `0`), and an override should be 1 MiB or greater.